Progressive disclosure, as used in the memory-management skill of Anthropic's productivity plugin (anthropics/knowledge-work-plugins), means reading memory in stages. Claude is to load the short file CLAUDE.md for quick parsing of any request and go into the `memory/` directory when it needs full context for execution. The skill illustrates this with a made-up task, drafting an email to "todd" about the "PSR." CLAUDE.md shows that Todd is Todd Martinez and PSR is the Pipeline Status Report, while `memory/people/todd-martinez.md` adds that he prefers Slack and is direct.